**Questions and answers: the Claude Cookbook knowledge graph guide**

*What does it teach?* "Knowledge graph construction with Claude", which Anthropic published on March 23, 2026, shows how to go from unstructured text to a queryable graph. Claude is used for four jobs: extracting entities, mining relations between them, deduplicating them, and answering multi-hop questions over the graph.

*Why not rely on RAG?* Retrieval-augmented generation (RAG) won't chain facts that are spread over separate documents. A question like "which vendors are connected to this incident" or "who works with people who worked on project X" has no single document containing its answer. Once entities are nodes and typed relations are edges, the chain of reasoning is a path that can be traversed.

*What has to be installed?* The code is Python and uses the Anthropic SDK with five other packages.

```
pip install anthropic requests networkx matplotlib python-dotenv pydantic
```

After the imports, the setup calls `load_dotenv()` and then creates the client with no arguments.

```python
import anthropic
from dotenv import load_dotenv

load_dotenv()
client = anthropic.Anthropic()
```

*How can I tell whether the extraction is any good?* The guide measures it, computing precision and recall against a gold set (a reference list of correct answers). It also reasons about the tradeoff between cost and quality for its two models, Haiku (`claude-haiku-5-5`) and Sonnet (`claude-sonnet-5-5`).